Whether an Excel valuation workbook is ready for a client depends partly on its borders, according to Anthropic's instructions for discounted cash flow (DCF) models: a model lacking professional borders does not meet the bar, so borders are required. The system has three weights, 0.5pt thin, 1pt medium and 1.5pt thick, and it deliberately leaves the cells within a table unbordered so a reader can scan them. These rules are given to Claude by the dcf-model skill in the model-builder plugin of the financial-services repository on GitHub.